`docker compose -p "${NEW:?}" up -d` starts the tunnel client of the second Compose project in a no-gap change to a Claude Enterprise MCP tunnel on Docker Compose. `NEW` is the shell variable that the previous step set to the second project's name, and that project's proxy is already running. The full step 3 command also pauses five seconds and shows the `tunnel-client` log:

```bash
docker compose -p "${NEW:?}" up -d && sleep 5 && docker compose -p "$NEW" logs tunnel-client
```

Proceed only when the log includes `relay authenticated` and contains no `at capacity` line. Otherwise, remove the new project and undo or correct the edit before another attempt.